Noor, a backend developer on a warehouse system, is staring at an OpenAPI description that has grown into one very long file. She wants to break it into pieces for editing, check it for problems, and combine it again when she needs a single file.

The Redocly plugin for Claude includes the `redocly-cli` skill for such tasks. It covers Redocly CLI, Redocly's command-line tool, for OpenAPI, AsyncAPI, Arazzo and Overlay descriptions and for Markdown docs. The skill is used when a user wants to lint, bundle, split or join an API description, or to apply decorators or overlays. Noor's requests are on that list: she would split the file, lint it and bundle it. If a colleague later brings an AsyncAPI or Arazzo description, the same skill covers those formats.